AI voice agents that place outgoing phone calls and answer incoming ones can be built and operated with a service called Synthflow. Someone who wants to work on such agents from a chat conversation can find its connector in the Claude marketplace. The tagline on that listing, "Build and manage AI voice agents from chat," belongs to the Synthflow connector.